"There's a syntax error in my primes.py file. Can you help me fix it?" names a file but shows none of its contents. In the text editor tool flow on the Claude API, a supported model such as claude-opus-5-6 therefore looks before editing. It works out what to inspect, which can be a file's contents or a directory listing. The response expresses this as a `tool_use` content block holding the `view` command, as in this directory request:

```json
{
  "type": "tool_use",
  "id": "toolu_02B19r91rw91mr917835mr9",
  "name": "str_replace_based_edit_tool",
  "input": {"command": "view", "path": "src/"}
}
```